`web_search_result_location` is the citation type produced by the Claude API's web search tool, for which citations are always enabled. Each citation gives the cited source's `url` and `title`, up to 150 characters of the cited content in `cited_text`, and an `encrypted_index`, a reference that must be passed back in multi-turn conversations.

```json
{
  "type": "web_search_result_location",
  "url": "https://en.wikipedia.org/wiki/Claude_Shannon",
  "title": "Claude Shannon - Wikipedia",
  "encrypted_index": "Eo8BCioIAhgBIiQyYjQ0OWJmZi1lNm..",
  "cited_text": "Claude Elwood Shannon (April 30, 1916 – February 24, 2001) was an American mathematician, electrical engineer, computer scientist, cryptographer and i..."
}
```